The session link is the last item Claude carries over from the onboarding example answer given by CAISey, CAIS's assistant, in Anthropic's Claude for Financial Advisors plugin. The plugin's rules tell Claude to give it after the citations, with its address whole. Claude presents it as the place where the advisor can read the thread in CAIS with its sources.